**Effort and budgets: where the eval takes over**

Effort and budgets open the second group of Claude API cost levers. Earlier levers such as prompt caching, token hygiene and batch processing lower spend without lowering output quality. Starting with effort and budgets, and continuing through every later lever, capability is given up in exchange for lower cost. Each of these changes is therefore made alone and measured on the project's eval before another is tried.